**Which proxy a plugin's bundled MCP server is reached through**

A remote MCP server that ships inside a marketplace plugin or a user-added plugin is reached from the Claude tab of Claude Desktop on 3P by the agent, meaning the Claude Code engine behind the session. A web fetch, a plugin install or an agent-made remote MCP connection in a Code session also comes from the agent. Each of these goes through the single proxy resolved for the inference endpoint, the same one that carries inference requests.